**Q: Claude Code denied a Bash command that looked tiny. It only used a variable holding a big blob of text. Why?**

The size of what the variable expands to is the cause. Claude Code 2.1.327, released November 17, 2026, changed Bash commands whose variables expand to very long text so that they are denied. A command can be short as typed and still be denied because of its expanded value.

The denial comes with a message giving two ways forward: use shorter values, or use a file. In your case, putting the blob in a file and having the command work with that file follows the message's advice.